The systems question in `/scaffold-commerce-agent`, a command of the commerce-builder plugin, pairs one system with each backend method. A shopping agent has catalog and search, cart, orders, profile, policy content, and fulfillment. A merchant agent has metrics, listings, inventory and order issues, pricing, and campaigns. The user marks each as live, sandbox, not wired yet, or absent, where absent means the business has no such system. The default is not wired yet, and supplying a data export makes the backend fixture-backed.